**Decision guide: choosing a connection path with the build-connector skill**

The build-connector skill belongs to Anthropic's small-business plugin. Its discovery guide, `discovery.md`, has Claude work through these questions in order and stop once a match turns up.

1. **Does a Claude native connector or an MCP server exist for the tool?** If so, the whole job is guiding the owner through connecting it.
2. **Is the tool on Zapier with the specific trigger or action needed?** An app that is listed but lacks that action is not a match.
3. **Is there a documented API?** The answer never ends the search. Under the skill's rule, even a clean documented API counts as context and is not a build path. Building happens on Zapier, or through a scheduled export when Zapier lacks the tool.
4. **Can the tool send a scheduled export?** This means a report or CSV file that the system delivers on a timetable. Claude looks under reporting settings, scheduled reports, subscriptions or automated delivery. Although this check comes fourth, the guide rates it as underrated and often the best answer.
5. **Is there genuinely nothing?** The guide calls this last case rarer than it looks but real, because some older on-premise and vertical systems have no external surface at all. Claude should say so honestly and lay out whatever options remain.

**Before any build starts**

Claude states what discovery found and what it means in time. The report gives cost, effort and blocker in three lines, which the guide considers enough for the owner to decide. In its sample, Claude says the tool is on Zapier, warns that the owner's volume lands on Zapier's paid tier, and estimates about twenty minutes of setup.